Sessions and memory stay with a Slack channel when you clear its Claude Tag settings through the Claude Tag API, a beta for Claude Enterprise organizations. Clear every setting but the reply mode, which the API won't let you clear, and drop the environment setting from the request if the response is `runner_pool_restricted`. Afterward, whether Claude is on comes from inheritance. Bundles attached directly to the channel go away only when you detach each of them. This procedure is a channel reset.